`gem 'nokogiri', '~> 1.16'` shows how to pin a gem version in a Ruby script that an Agent Skill bundles in `scripts/` and that declares its gems with `bundler/inline`. Explicit pins are needed because this inline setup has no lockfile.

```ruby
require 'bundler/inline'

gemfile do
  source 'https://rubygems.org'
  gem 'nokogiri', '~> 1.16'
end
```

One caution applies to `bundler/inline`: an existing `Gemfile` or `BUNDLE_GEMFILE` environment variable in the working directory can interfere with the script.